The question bank in the interview-prep skill, part of Anthropic's human-resources plugin, is built competency by competency. For each competency it provides 2-3 behavioral questions, of the form "Tell me about a time...", and 1-2 situational questions, of the form "How would you handle...". It also supplies follow-up probes for each competency.